`MockHttpClient`, at `anthropic::transport::mock::MockHttpClient`, is the mock client of the Anthropic Rust SDK (in beta). It requires the `test-util` Cargo feature. You queue responses on it with `push_message()`, run your code against `api.client()`, and inspect the recorded request with `last_request()`.

```rust
use anthropic::{
    transport::mock::MockHttpClient,
    types::messages::{Message, MessageCreateParams, MessageParam, Model},
};

#[tokio::main]
async fn main() -> anthropic::Result<()> {
    let api = MockHttpClient::new();
    api.push_message(Message::mock("Hi!"));

    let question = MessageParam::user("Hello, Claude");
    let params = MessageCreateParams::builder()
        .model(Model::ClaudeOpus5_6)
        .max_tokens(1024)
        .messages([question])
        .build();
    let message = api.client().messages().create(params).await?;

    assert_eq!(message.text(), "Hi!");
    assert_eq!(api.last_request().json()["max_tokens"], 1024);
    Ok(())
}
```